**How do I send a user's text to a Managed Agents session?**

To pass something a person typed into a Claude Managed Agents session (beta), put the words in a text block, place that block in the `content` list of an event typed `user.message`, and wrap the event in a top-level `events` array. The result is the SendEvents request body. In the Python and TypeScript SDKs the matching method is `client.beta.sessions.events.send`, and in Go it is `client.Beta.Sessions.Events.Send`.

```json
{"events": [{"type": "user.message", "content": [{"type": "text", "text": "Hello"}]}]}
```